**What Endor Labs AI Plugins is for**

Endor Labs AI Plugins, titled Endor Labs Agent Kit in the Claude plugin marketplace, is a Claude Code plugin for application security scanning. Its marketplace listing says that it brings this scanning directly into the development workflow. The stated aim is that developers can scan, prioritize, and fix security risks across their software supply chain without leaving their coding environment.